# Troubleshooting a Claude Desktop move to a new computer (Claude for Government)

These entries apply to Claude Desktop connected to Claude for Government, when you move data by exporting a zip file on the old computer and importing it on the new one. Your organization has to allow the move.

**Symptom: the Import and export page in Settings has no Export button.**
Start by updating Claude Desktop, then ask your administrator. Moving to a new computer is a feature the administrator can turn on.

**Symptom: Claude ignores a project's instructions after the import.**
This is expected. Imported project instructions have no effect on Claude until you accept them.

**Symptom: an imported chat asks for confirmation when you send a message.**
Claude asks this once in each imported chat, on the first message you send there. Select **Trust and resume** and the chat continues.

**Symptom: a connector, a sign-in, or a project folder is missing.**
The zip file leaves some data behind. Sign-ins, connectors (which let Claude reach another service), and folders you added to a project or task are examples of what does not move.

**Symptom: Claude Desktop shows a list of projects that are in both imports.**
The list appears when the import from Claude for Government Web already ran on the new computer. Using both imports is supported. Choose **Merge into existing** so that each project shows up a single time.

**Symptom: skills, plugins, or scheduled tasks came over but are off.**
With **Import as my own**, saved skills, uploaded plugins, and scheduled tasks come along only if your organization allows them, and they are turned off on arrival.